**`managedMcpServers` as a replacement for a plugin server**

A `managedMcpServers` entry in Claude Desktop on 3P (third-party) takes the place of a plugin's remote MCP server when the two match. A match means the same `url` or the same name as the server that the plugin declares in `.mcp.json`. The administrator's replacement entry needs three things:

- a `transport`
- the plugin server's `url`
- either `oauth` or `headersHelper`